**We're a hedge fund and FactSet client. What does FactSet's partnership with Anthropic give us, and does FactSet use Claude internally?**

FactSet has addressed both points on Anthropic's Claude for financial services page. It said its clients, which include institutional investors, asset managers, hedge funds and banks, increasingly want to run AI-assisted workflows directly against select sets of FactSet data. Partnering with Anthropic, FactSet said, lets it bring Claude into a hosted programmatic environment where clients can reason over its foundational market data, research and analytics in the tools they already use. On the internal side, FactSet reported firm-wide Claude Code adoption across its engineering organization and said this was accelerating how quickly it can ship those capabilities.